**I want Claude to check what the same item costs at a bunch of online stores. With TinyFish, does it have to go through them one after another?**

It doesn't have to. The web agent in the TinyFish plugin for Claude, the tool that automates website tasks in a remote browser, can run one task across many sites in parallel. TinyFish's marketplace listing presents this for price comparison and shopping. The agent can compare prices and check product availability and stock availability. The same parallel approach gathers ecommerce product data, product listings, job listings, and real estate listings.